Manual steps replace three missing services during a supplier sourcing event. Uploads of the drawing and specification stand in for the Microsoft 365 document library. Pasted or uploaded bids stand in for Microsoft 365 mail, with no search for replies; outgoing emails remain drafts whether mail is connected or not. A printed response tracker, which the user pastes back on the next run, stands in for memory because nothing is stored. These substitutions are specified by `supplier-quote-request`, a skill in the Claude for Manufacturing plugin.